**Measuring whether a custom skill makes answers better**

Loading and helping are two separate things. If you send Claude a few prompts and see your custom skill activate, you have learned that it triggers, but nothing yet about the quality of the output. Measuring improvement takes agreed test prompts, a run of the skill against them, a look at what came back, and revisions based on it. Anthropic publishes a skill that handles this cycle and also helps with writing skills in the first place. Its name is `skill-creator`.